**A 400 response caused by query encoding**

A 400 from Claude Code's self-hosted Agent Proxy can come from how a tool encodes its query string. One trigger is a malformed percent escape, either in the name of any parameter or in the value of a parameter listed for masking. Another is a literal `;` or `#` next to a listed parameter, which you fix by sending `%3B` for `;` and `%23` for `#`. These responses occur when query redaction is on, meaning parameters are named in `SELF_HOSTED_AGENT_PROXY_REDACT_QUERY_KEYS`.